# Questions and Answers: The Greet Command in the Claude Agent SDK for Python

**What can a plugin add to Claude Code?**

According to the Greet Command in the demo plugin of the Claude Agent SDK for Python, plugins can be used to extend Claude Code in four ways: with custom commands, with agents, with skills, and with hooks.

**Where can a developer see an example of a plugin command?**

The GitHub repository anthropics/claude-agent-sdk-python contains an example demo plugin. Its custom greeting command, titled "Greet Command", is defined in the Markdown file `examples/plugins/demo-plugin/commands/greet.md`, inside the plugin's `commands` folder.

**What is Claude told to do when a user runs the Greet Command?**

Claude is instructed first to give the user a warm greeting. It is then to make the origin of the message clear, in the file's words by explaining "that this message came from a custom plugin loaded via the Python SDK." Finally, it is to describe the uses of plugins, telling the user that they extend Claude Code with custom commands, agents, skills, and hooks.

**Is the Greet Command written in Python?**

No. Although it sits in the repository of the Python SDK, `greet.md` is a Markdown document made of a heading, a one-sentence description ("This is a custom greeting command from the demo plugin."), and a paragraph of instructions in ordinary English.

**What does the Python SDK itself require?**

The repository's README lists Python 3.10+ as a prerequisite and gives this installation command, noting that the Claude Code CLI is bundled with the package:

```bash
pip install claude-agent-sdk
```